`'debug'`, `'info'`, `'warn'`, `'error'` and `'off'` are the log levels of the Anthropic TypeScript SDK, listed from most to least verbose:

- `'debug'` shows debug messages, info, warnings and errors.
- `'info'` shows info messages, warnings and errors.
- `'warn'` shows warnings and errors, and it is the default.
- `'error'` shows errors only.
- `'off'` shows no log messages.

The level is set with the `logLevel` client option or the `ANTHROPIC_LOG` environment variable.